A conference moderator will interview an engineer on stage and has a transcript of the engineer's earlier talk. She wants questions that let the guest show real depth, and she is unsure how to phrase that request to Claude. The Claude Cookbook Deepgram notebook (published April 10, 2024) supplies wording. It puts the request in the system prompt, the task instructions passed as the `system` parameter of `client.messages.create` in the Anthropic Python SDK, on a call to `claude-opus-5-5`. The prompt begins:

```text
Your task is to generate a series of thoughtful, open-ended questions for an interview based on the given context. The questions should be designed to elicit insightful and detailed responses from the interviewee, allowing them to showcase their knowledge, experience, and critical thinking skills.
```

The "given context" is the transcript, which the notebook sends as the user message. Later sentences of the prompt rule out yes/no questions and those with obvious answers.